The Claude Code Migration Kit is a starter kit for running large-scale language migrations with Claude Code. It lives in the GitHub repository anthropics/code-migration-kit-with-claude-code and collects the prompts, templates and scripts behind the process described in the blog post "How Anthropic runs large-scale code migrations with Claude Code". Its README labels it reference code and a companion to that post. The repository is not actively maintained, and nobody monitors its issues or pull requests.